**Q: I want a button inside my MCP App that reruns the tool. Do I write a request to my server's `/mcp` endpoint from the frame?**

The MCP Apps SDK gives you a method for this. `app.callServerTool` on `App`, the JavaScript browser client in `@modelcontextprotocol/ext-apps` 1.x, calls a server tool through the host and returns the result. The MCP Apps quickstart's **Roll again** button works that way: `ontoolinput` saves the arguments of the tool call in `lastArgs`, and the click handler passes them to `roll_dice` again.

```js
let lastArgs = { sides: 6, count: 1 };
app.ontoolinput = ({ arguments: args }) => { if (args) lastArgs = { ...lastArgs, ...args }; };
$("again").onclick = async () => show(await app.callServerTool({ name: "roll_dice", arguments: lastArgs }));
```

In that code, `$` wraps `document.getElementById`, and `show` is the drawing function that also handles `app.ontoolresult`, so the new roll renders like the first.